A nightly job at a logistics firm runs Claude Code with `claude -p`. One morning Tomasz, who looks after it, finds that the run quit because the configuration file in the home folder was damaged. Nobody is awake at that hour to repair it, so he wants the job to recover and carry on.

The setting he needs arrived in Claude Code 2.1.348 and is named `CLAUDE_CODE_RESTORE_CONFIG_FROM_BACKUP`. With it set, `claude -p` restores a damaged `~/.claude.json` from its newest good backup instead of exiting.

The recovery is conditional: it happens only when `CLAUDE_CODE_RESTORE_CONFIG_FROM_BACKUP` is set, and the changelog describes it for `claude -p`. Tomasz sets it for the nightly job, and a broken `~/.claude.json` is then replaced by the most recent backup that is still good.